**Counting what context management removed in the beta Messages API**

How many thinking turns did a request to Claude's beta Messages API (`POST /v1/messages`) clear? That count is `cleared_thinking_turns`, found on the entry of type `clear_thinking_20251015`. The count of cleared tool uses is `cleared_tool_uses`, found on the entry of type `clear_tool_uses_20250919`. For a token figure, both entry types include `cleared_input_tokens`. These entries belong to the response array `context_management.applied_edits`. An example entry with made-up values:

```json
{"type": "clear_thinking_20251015", "cleared_input_tokens": 950, "cleared_thinking_turns": 1}
```